# Decision Guide: The Zoom Video SDK on Zoom For Government

Zoom For Government, abbreviated ZFG, gets its own setup instructions in the Framework Integrations guide of the Zoom plugin (anthropics/knowledge-work-plugins, `partner-built/zoom-plugin`). There is one prerequisite and one choice to make.

**Is the application using Zoom For Government?** If so, the guide says that a separate SDK key is needed, and that it comes from marketplace.zoomgov.com. The requirement applies whichever option below is chosen.

**Option 1: make the change in the dependency list.** Install the ZFG-specific version of the package.

```json
{
  "dependencies": {
    "@zoom/videosdk": "1.11.0-zfg"
  }
}
```

With that version in place, the client is initialized with two arguments.

```javascript
client.init('en-US', 'Global');
```

**Option 2: make the change in the initialization call.** This route uses a custom web endpoint. The second argument becomes a zoomgov.com library URL, and a third argument sets `webEndpoint`.

```javascript
client.init('en-US', 'https://source.zoomgov.com/videosdk/1.11.0/lib', {
  webEndpoint: 'www.zoomgov.com',
});
```

| | Option 1 | Option 2 |
|---|---|---|
| Where ZFG is named | Package version `1.11.0-zfg` | Arguments to `client.init` |
| First argument | `'en-US'` | `'en-US'` |
| Second argument | `'Global'` | `'https://source.zoomgov.com/videosdk/1.11.0/lib'` |
| Options object | None shown | `{ webEndpoint: 'www.zoomgov.com' }` |

Three zoomgov.com hostnames appear in these instructions, each with a different job: marketplace.zoomgov.com issues the SDK key, source.zoomgov.com appears in the library URL, and www.zoomgov.com is the value of `webEndpoint`.